**Q: I'm new to plugin testing. During `claude plugin eval`, Claude gets denied whenever it tries to run a shell command or write a file. How do I let it?**

Grant those tools on the command line. In the eval runs that Claude Code makes for your plugin, built-in tools beyond the read-only set need your explicit grant, and calls to them are denied without one. The `--allow-tools` flag gives the grant. To permit shell commands and file writing, name `Bash` and `Write`:

```bash
claude plugin eval . --allow-tools Bash Write
```

If you grant `Bash` and runs are still refused, read the full error in the summary table's `NOTES` column, because the per-run progress line cuts it short.